**Axe Accessibility: Deque's Toolkit for Coding Agents**

Axe Accessibility is a plugin in the Claude marketplace on claude.com. Its listing describes it as "Deque's accessibility toolkit for coding agents."

The listing's central claim concerns where accessibility work happens. It says that with the plugin the agent "builds, tests, and remediates accessibility in the loop, so it's never a separate, manual chore." Remediation here means fixing the accessibility problems that testing finds.

The listing names two current capabilities. The first is the Axe MCP Server workflow, written as scan -> remediate -> verify. The second is a set of guided tests that run on request and cover three areas: keyboard access, interactive elements and modal dialogs. The listing presents this as the present scope and adds that it is "expanding over time."

Five components come with the plugin. One is the Axe MCP Server itself, which runs on the user's own computer. The other four are skills, each with a description of the situations in which it should be used:

- `mcp-audit`
- `mcp-generate-instructions`
- `mcp-setup`
- `mcp-usage`

The descriptions of the first three skills list requests that a user might make. The description of the fourth, `mcp-usage`, depends instead on the kind of task and on whether the server's tools are available.